**Q: Local sessions in Claude Desktop work with our model provider, so I expected SSH ones would too. Instead I get "SSH sessions can't use your model provider settings". Why?**

In an SSH remote session, Claude Code on the host needs an inference credential (its means of authenticating to your model provider) that works on that host. The card's details name one of two causes:

* **The credential kind is refused.** Switch to a kind that works on a remote host. If you use an Amazon Bedrock named profile, check the requirements for it.
* **The inference endpoint is on the device itself.** Point Claude Desktop at an endpoint that the host can reach.

Read the details first, because changing the credential and changing the endpoint are separate fixes.